# Worked example: retention and a long-running local session

The Claude Compliance API reports two timestamps for each local session listed by `GET /v1/compliance/apps/sessions/local`, both in RFC 3339 and UTC. `created_at` marks the first retained inference call, and `updated_at` marks the last. The retention boundary is the point in time before which a child organization's calls are no longer reflected.

Suppose a Claude Code session made three calls, on July 1, July 5 and July 9, each at 10:00 UTC.

| Retention boundary | `created_at` | `updated_at` |
|---|---|---|
| Before July 1 | July 1, 10:00 | July 9, 10:00 |
| July 3 | July 5, 10:00 | July 9, 10:00 |
| July 7 | July 9, 10:00 | July 9, 10:00 |

With the boundary at July 3, `created_at` does not become July 3. It is always the timestamp of a real call, the earliest one retained, and it lies strictly after the boundary. Across all three rows `updated_at` holds still, because retention removes only the oldest calls; it is affected only when the entire session has aged out. The last row shows the two values equal, which fits the rule that `updated_at` is always at or after `created_at`.

A separate limit works from the other end. The service can return at most 100,000 inference calls for one session. Beyond that, the session's `truncated` field, false by default and for every session within the bound, is true. The messages endpoint then returns the earliest calls up to 100,000 and ends before the session does. In that state `updated_at` is only a lower bound on the latest call, and the list and retrieve endpoints may disagree about it.